The `worker-classification` skill, in the employment-legal plugin of Anthropic's claude-for-legal repository, classifies a proposed worker engagement and flags gaps between the intended structure and what the facts support. Drafting is not part of its job. Its list of things it does not do includes drafting the contractor agreement or the statement of work (SOW), even when its analysis points toward a contractor or vendor structure.